**Worked example: reading four text editor results in the Claude Messages API**

In the Claude Messages API (`POST /v1/messages`), a `text_editor_code_execution_tool_result` block wraps one text editor outcome. The wrapper has a `tool_use_id`, an optional `cache_control` and a `content` object of one of four types. The objects below are sample values of `content`, one per type.

A view result comes first. `content` and `file_type` are required, and `file_type` is `text`, `image` or `pdf`. The numbers `num_lines`, `start_line` and `total_lines` are optional.

```json
{"type": "text_editor_code_execution_view_result",
 "content": "a = 1\nb = 2\n", "file_type": "text",
 "num_lines": 2, "start_line": 1, "total_lines": 2}
```

A create result is the smallest, with a single boolean named `is_file_update`.

```json
{"type": "text_editor_code_execution_create_result", "is_file_update": false}
```

In a string replacement result, every field other than `type` is optional: the `lines` array of strings and the numbers `old_start`, `old_lines`, `new_start` and `new_lines`.

```json
{"type": "text_editor_code_execution_str_replace_result",
 "old_start": 2, "old_lines": 1, "new_start": 2, "new_lines": 1}
```

An error result carries an `error_code` and may add an `error_message`.

```json
{"type": "text_editor_code_execution_tool_result_error",
 "error_code": "file_not_found", "error_message": null}
```

Besides `file_not_found`, the text editor error can use `invalid_tool_input`, `unavailable`, `too_many_requests` or `execution_time_exceeded`. None of the four types has `stdout` or `return_code`, so code that reads those fields needs a separate path for text editor results.